**Annotated schema: telling definition text from message content in a strict tool request**

In a HIPAA workload, strict tool use allows protected health information (PHI) in prompts and responses only. Applying that rule means knowing which parts of a request count as schema. This Python SDK request to Claude Opus 5.6 holds no health data and serves only to show the layout.

```python
import anthropic

client = anthropic.Anthropic()
response = client.messages.create(
    model="claude-opus-5-6",
    max_tokens=1024,
    messages=[{"role": "user", "content": "Find a hotel in Paris for 2 guests from June 1, 2026"}],
    tools=[
        {
            "name": "search_hotels",
            "strict": True,
            "input_schema": {
                "type": "object",
                "properties": {
                    "city": {"type": "string"},
                    "check_in": {"type": "string", "format": "date"},
                    "guests": {"type": "integer", "enum": [1, 2, 3, 4]},
                },
                "required": ["city", "check_in"],
                "additionalProperties": False,
            },
        }
    ],
)
```

**`"strict": True`** makes Claude's tool inputs follow the schema below it.

**`messages`** is message content, as is the response. HIPAA safeguards cover both, so PHI may appear there.

**`city`, `check_in` and `guests`** are property names, the first schema location that must never contain PHI.

**`[1, 2, 3, 4]`** is a set of `enum` values, the second such location. The third and fourth are `const` values and `pattern` regular expressions. This schema uses neither, but the prohibition covers them equally.

The split exists because the API caches compiled schemas apart from message content, without the PHI protections that prompts and responses get. Notice that the word "Paris" sits in the prompt, while the schema only declares `city` as a string. A HIPAA workload uses the same arrangement, with generic field definitions in `input_schema` and any PHI confined to the messages.